Before a lunchtime workshop, Gareth has to tell twelve colleagues what to install so that each laptop can run a Java chatbot that searches the web. He assumes a JDK will be enough, since the project is written in Java.

The Spring AI Brave Search chatbot, the Java example client for the Model Context Protocol (MCP), needs five things:

- Java 17 or higher
- Maven 3.6+
- npm, which includes `npx`
- an Anthropic API key for Claude
- a Brave Search API key

The npm requirement is the easy one to miss. The example's server configuration names `npx` as the command that launches the Brave Search MCP server, and `npx` arrives with npm. Gareth's checklist should also remind attendees to keep both API keys secure.